**Q: Commands and agents in the `code-quality` sample plugin: one file each, or folders?**

One Markdown file each. `code-quality` is the sample Claude Code plugin in the standard plugin example of the `plugin-structure` skill, which belongs to the `plugin-dev` plugin in `anthropics/claude-plugins-official`. Its `commands/` directory holds three files, `lint.md`, `test.md` and `review.md`. Its `agents/` directory holds two, `code-reviewer.md` and `test-generator.md`. Neither directory has subfolders, which sets them apart from the plugin's skills, where each skill gets a directory of its own.

```
commands/
├── lint.md
├── test.md
└── review.md
agents/
├── code-reviewer.md
└── test-generator.md
```